**Code execution tool (Messages API)**

Code execution is a tool in Anthropic's Messages API that gives Claude a container on Anthropic's side. Inside that container Claude can run the Python it writes, and it then answers from what the code prints. Because the container is hosted by Anthropic, the Python does not run on the developer's machine. A developer turns the tool on with a single entry in the request's `tools` list.